# One Claude Tag credential, followed from submission to a new secret

This case study tracks a Bundle credential through the Activity Feed at a Claude Enterprise organization that has the Compliance API on and uses the beta Claude Tag API.

**Submission.** A colleague submits the credential for approval through a setup link in claude.ai. That route adds its own events: `ccr_agent_proxy_provisioning_link_submitted` on submission and `ccr_agent_proxy_provisioning_link_enabled` on approval. A refusal would have recorded `ccr_agent_proxy_provisioning_credential_rejected`.

**A rename and a new host.** An admin edits `display_name` and `allowed_hosts`. The `updated_fields` list of `ccr_agent_proxy_credential_updated` shows `display_name` and `host_constraint`, the feed's name for the hosts. An edit to `auth` would show as `auth`.

**Narrower paths.** Next, only `path_prefixes` changes. The single event is `ccr_agent_proxy_rule_updated`, and the new prefixes aren't in it. Credential and rule events never carry a secret or the text of a path prefix or path pattern.

**A secret replaced by script.** A request to the Claude Tag API supplies a new secret. The feed records `ccr_agent_proxy_credential_updated`, and the `id` stays the same.

**A secret replaced by hand.** Later, a person types a secret into claude.ai. This records `ccr_agent_proxy_credential_rotated`, and the credential receives a new `id`, shown in `credential_id` with the old one in `previous_credential_id`.

The same history looks thinner in an organization that uses a customer-managed encryption key, or that couldn't be checked for one. Credential and rule events still hold their IDs there, but fields such as `updated_fields`, `hosts` and `methods` are empty regardless of what was edited.